**Q: Any automated way to spot abandoned open-source packages?**

A: OpenSSF Scorecard does this. It automatically scores every dependency on signals like branch protection, fuzzing coverage, signed releases and maintainer activity. It runs in CI (continuous integration) and helps identify unmaintained packages.

Anthropic's "Zero Trust for AI Agents" guide explains the need by noting that most software supply chains are mostly open source, and most open-source projects have no service-level agreement. The guide recommends wiring Scorecard in alongside an AI Bill of Material (AI-BOM), which tracks model provenance, training dataset lineage and fine-tuning parameters. With both in place, model components and code dependencies carry the same risk signals.